**Some of our environment token events have an empty `workspace_id`. I take that to mean the token isn't tied to any workspace?**

That reading isn't quite right. On the Compliance API activities `environment_token_minted` and `environment_token_revoked`, returned by `GET /v1/compliance/activities`, an unset `workspace_id` means no workspace was given, and that stands for the organization's default workspace, if it has one.

When the field is set, it holds the tagged ID of the workspace given at the time of the action: at generation for `environment_token_minted`, and at revocation for `environment_token_revoked`. These activities cover environment access tokens, which the Claude Console calls environment keys. The field is an optional string or null, so handle both a missing value and a null one.